# Troubleshooting stored transcripts: Claude Agent SDK `SessionStore` adapters (TypeScript)

These entries cover the reference S3, Redis and Postgres adapters in the Claude Agent SDK for TypeScript. A `SessionStore` mirrors session transcripts to a backend: `append()` writes entries and `load()` reads them back. The adapters are reference code, not maintained for production.

**Entries are missing although the conversation finished normally (any adapter).** A failed `append()` never blocks the conversation. The failure is logged and surfaces as an error message in the stream. Look for those errors, and monitor for them so that gaps in the mirror do not pass unnoticed.

**Session data vanished from Redis with no error.** Eviction silently discards session data. Set `maxmemory-policy noeviction` or move the adapter to a dedicated DB. If memory growth is the underlying problem, note that the lists are unbounded and that a subclass can apply a TTL with `EXPIRE`.

**`load()` returns S3 entries out of order.** The S3 adapter writes a new part file on each `append()` and orders parts by the client-side wall clock. Several writer instances whose clocks differ by more than 1 second may produce the wrong order. Use NTP, or allow one writer per session.

**`load()` is slow on a long S3 session.** Beyond 1000 part files, pagination still works correctly, but latency rises linearly. Consider compacting parts periodically.

**Postgres entries come back with keys in a different order.** The `jsonb` type reorders object keys. The contract is unaffected, because the SDK never byte-compares entries. Remove any byte comparison from your own code.